An outside counsel partner handed an AI-drafted evidence chart asks whether the page and line references can be trusted. The citation guardrail of the /claim-chart skill (litigation-legal plugin, Anthropic's claude-for-legal repository) treats every pin cite as a claim about the source, whether it is a column/line, page, deposition page:line, Bates number or ¶. The attorney verifies each one. Claude is told not to fabricate cites: if a cite cannot be produced, the cell is marked `needs-evidence` or `gap`.

A second guardrail covers attribution. Every verbatim quote must have its source recorded in the companion CSV and in the spreadsheet's hidden source column. The skill's stated reason is that "A quote without a source is not evidence." In practice, the partner checks each cite against the underlying document and marks the blank `Verified` column.